A freelance developer has just finished a new API endpoint for a client and still faces the chores around it: tests, the specification, and version control. Postman's Agent Mode, the AI assistant that Claude models power by default, is described in Anthropic's case study as handling that sequence. A developer can point Agent Mode at an API endpoint and have it generate a complete workflow, which means creating a Postman collection, writing tests, updating the OpenAPI spec, and keeping everything versioned in Git.

If the client also wants a working application, Agent Mode can generate a full-stack CRUD (create, read, update, delete) app from a team's APIs, including frontend and backend, without switching tools. It can do so because it has full context of the developer's workspace.